**New here. I see IDs beginning `claude_proj_` in compliance activity output, and some have `doc` in them. Are they the same kind of thing?**

No, they identify two different objects. In activities returned by the Claude Compliance API's `GET /v1/compliance/activities`, a Claude project is identified by `claude_project_id`, a tagged ID that looks like "claude_proj_01HX...". A document inside a project is identified by `claude_project_document_id`, which looks like "claude_proj_doc_01HX...".

Since the document form also begins with `claude_proj_`, the field name is the clearer guide to which one you're holding. Some activities carry both: `claude_project_document_deleted`, for example, includes the ID of the deleted document and the ID of the project it was deleted from.